**Q: My MCP client registered with the first authorization server in the list. Since the same MCP server lists all of them, I can reuse that client ID and token with the second one, right?**

No. In the Model Context Protocol (MCP) specification, version 2026-07-28, every entry in the `authorization_servers` field of a server's Protected Resource Metadata is an independent OAuth 2.0 authorization server. Appearing in the same list doesn't link them. A client identifier is unique to the authorization server that issued it, consistent with RFC 6749 Section 2.2. Two rules follow for your client: it MUST maintain separate registration state, meaning client credentials and tokens, for each authorization server, and it MUST NOT assume that one authorization server will accept credentials that are valid for another. Store those values per authorization server.